**Design note: an audit log of tool permission checks**

*Scope: a client that consumes the event stream of Claude Managed Agents (beta) and stores how each tool call was permitted.*

**Events to capture.** Three event types record a permission check, whichever policy is in force: `agent.tool_use`, `agent.mcp_tool_use` and `agent.custom_tool_use`.

**Fields to store.** `evaluated_permission` holds the outcome, one of `"allow"`, `"ask"` or `"deny"`. `evaluation` is an object whose `type` identifies the policy responsible. The fixed policies map directly: `{"type": "always_allow"}` comes with `"allow"`, and `{"type": "always_ask"}` comes with `"ask"`.

**The `auto` case.** Under `auto`, where the server judges each call, `evaluation` contains a nested `evaluated_permission`. Its `type` duplicates the top-level outcome, so the log needs only one outcome column. For `ask` and `deny`, a `reason_code` is added, as in `{"type": "auto", "evaluated_permission": {"type": "deny", "reason_code": "high_risk"}}`. We store that code and branch on it, and we do not show it to end users.

**Optional fields.** The schema must allow for three gaps:

1. Events recorded before `evaluation` existed lack the object. We infer the policy from the outcome: `"allow"` is read as `always_allow`, and `"ask"` is read as `always_ask`.
2. A call to a tool that the session has not enabled is denied with no policy evaluated. It arrives as `evaluated_permission: "deny"` without `evaluation`, so the policy column stays empty.
3. On Amazon Bedrock, `evaluated_permission` appears on an `agent.custom_tool_use` event only when at least one of the agent's custom tools sets a `permission_policy`. The outcome column therefore has to be nullable for those events.

**Unknown values.** The parser tolerates an `evaluation` type or a `reason_code` that it does not recognize.